**`streamHandlerExecutor` (Anthropic Java SDK)**

`streamHandlerExecutor` is a client builder method in the Anthropic Java SDK for the Claude API. It sets the executor that runs async stream handlers across the whole client, replacing the default per-client cached thread pool. Each async stream holds one of its threads until the stream ends. This example configures a fixed pool of 4 threads.

```java
import com.anthropic.client.AnthropicClient;
import com.anthropic.client.okhttp.AnthropicOkHttpClient;
import java.util.concurrent.Executors;

AnthropicClient client = AnthropicOkHttpClient.builder()
    .fromEnv()
    .streamHandlerExecutor(Executors.newFixedThreadPool(4))
    .build();
```